Traffic logs from a freight-quote service written in Go show `files-api-2025-04-14` on each file call, although a search of the repository finds that string nowhere. The developer wants the current Files API response shapes and can't see what is adding the old beta header.

The SDK adds it. In earlier releases of Anthropic's SDKs, the beta namespace (`client.Beta.Files` in Go, `client.beta.files` in Python) sends `files-api-2025-04-14` by itself, even when the caller passes no beta names. The fix is to call the stable namespace:

| SDK | Stable namespace |
| --- | --- |
| Python, TypeScript, Ruby | `client.files` |
| C#, Go | `client.Files` |
| Java, Rust | `client.files()` |
| PHP | `$client->files` |

Staying on the beta namespace sheds the header only on releases that stopped sending it. For Go that change came in 1.68.0, and for Python in 1.2.0.